**Q: I'm parsing the result of `claude -p --cloud <session-id>` in CI and planned to use `--output-format stream-json`. What machine-readable output do I get, including on failure?**

Use `--output-format json`, because `stream-json` isn't supported with `--cloud <session-id>`.

```bash
claude -p "your message" --cloud <session-id> --output-format json
```

A successful send to the Claude Code cloud session returns `{ok, session_id, url}`. A failed send, such as one aimed at a missing or archived session, returns `{ok: false, session_id, error}`.

Your parser needs to handle a third case too. Configuration errors, such as an unsupported provider or a disabled organization policy, print to stderr without any JSON. Capture stderr as well, and don't assume that every failure produces a JSON object.